An export job at a real estate brokerage collects attachments from claude.ai chats, but it inspects only the messages that agents wrote. One agent reports that a file Claude handed her during a session in the cloud never reached the export folder.

The likely gap is the role filter. Messages returned by the Compliance API's Get chat messages endpoint have a `files` array. It typically appears on user messages, where it holds what the user attached, as claude.ai stored it: PDFs, images, spreadsheets, documents, and text attachments such as pasted text. On an assistant message, `files` can also include files that Claude gave the user from a session in the cloud.

The job should read `files` on messages of both roles and allow for the value `null`. It runs against `GET /v1/compliance/apps/chats/{chat_id}/messages` with a Claude Enterprise organization's Compliance Access Key that has `read:compliance_user_data`.